**`client.beta.skills.versions`: `create`, `list`, `retrieve`, `delete`**

`client.beta.skills.versions` manages the versions of a skill in the beta namespace of the Anthropic TypeScript SDK. `create` and `list` take the `skillID` and send POST and GET to /v1/skills/{skill_id}/versions. `retrieve` and `delete` take the `version` as their first argument and send GET and DELETE to /v1/skills/{skill_id}/versions/{version}. Return types appear in the comments, `client` is the SDK client, and `params` stands for request parameters.

```ts
client.beta.skills.versions.create(skillID, { ...params });   // -> BetaSkillVersion
client.beta.skills.versions.list(skillID, { ...params });     // -> BetaSkillVersionsPageCursor
client.beta.skills.versions.retrieve(version, { ...params }); // -> BetaSkillVersion
client.beta.skills.versions.delete(version, { ...params });   // -> BetaDeletedSkillVersion
```